**Q: I put my frame loop directly inside `onStartSend` because the Zoom Meeting SDK calls it when it's ready for video. That's the right place to send from, isn't it? Nothing is going out.**

No, and that is probably why nothing goes out. According to the Zoom plugin's send-raw-data guide for the Zoom Meeting SDK on Windows, frames that fail to send are caused by blocking inside an SDK callback, since sending frames there blocks the SDK. The guide's fix is to send from a separate thread. `onStartSend` should only launch that thread and return:

```cpp
void onStartSend() override {
    std::thread([this]() { SendFrames(); }).detach();
}
```

Move your loop into a method such as `SendFrames`, which then runs outside the callback.